Delivering a custom pane, a set of instructions for Claude, and access to an external system doesn't take three separate packages in Claude Code. The pane comes from a mod, the instructions from a skill (a `SKILL.md` file), and the external tools from an MCP server. Those three, and settings hooks that run on lifecycle events as well, fit together inside a single plugin.